Sunny means merge freely, partly cloudy means some drag but still moving, overcast means expect delays, and stormy means hold and read the report. These moods belong to a standing status report kept on a single linkable page. The channel hears about it only on specific triggers: an incident opening, trunk becoming blocked or cleared, a health tier being crossed, an incident's status, severity or ETA shifting, or a staleness check-in. Silence is the common case for this opt-in `weather` skill of Anthropic's On-Call Kit.